Stopping people from setting up new Claude organizations or personal accounts on a company's verified domains is a parent-level task once the company has enrolled in centralized management, which is in beta on Enterprise plans. The setting is called Restrict organization creation, and it sits under Security on the console's Organizations page. An admin looking for the type or ID of any child organization under the parent gets that from Organizations too, since it lists all of them together.